`auto` with no determination and `always_ask`, the MCP default, are the cases in which a tool call pauses for approval in Claude Managed Agents (beta header `managed-agents-2026-04-01`). A run fired by a scheduled deployment has no client attached, so it waits indefinitely on such a call unless a `session.status_idled` webhook handler answers it. If the deployment enables async tools with `async_tools: {type: "enabled"}`, that webhook might not fire for the call, and the events of `running` sessions must also be listed.